**Q: I'm evaluating a prompt that gets Claude to write code through the Claude API. I read the responses and they look sensible. Is that enough of a check?**

No. A response can read sensibly and still fail to parse, or it can arrive wrapped in explanation you didn't ask for. For prompts that make Claude generate code, add code-based grading to your evaluation. Code-based grading is a technique in which your own code inspects each output and verifies two more things: that the generated code has valid syntax, and that the response follows the correct format. In a Python evaluation, this means small functions that try to parse each output as JSON, Python or a regular expression and return a score based on whether parsing succeeded.